Type safety, an interface that feels idiomatic in the chosen language, and built-in support for retries, streaming, error handling, and OpenTelemetry tracing are available to anyone calling the Claude Messages API from one of eight languages. Ruby, PHP, Java, Go, C#, TypeScript, Python, and Rust each have an official package that offers them, with Rust's still in beta. Anthropic calls these packages its client SDKs.